**The `tool_use` content block**

A `tool_use` block is a content block that may appear in a Claude API response when the request defined client tools in its `tools` parameter. It represents the model's use of one of those tools and has four fields: `type`, `id`, `name` and `input`. With a `get_stock_price` tool defined and the question "What's the S&P 500 at today?", the block might read:

```json
{
  "type": "tool_use",
  "id": "toolu_01D7FLrfh4GYq7yT1ULFeyMV",
  "name": "get_stock_price",
  "input": { "ticker": "^GSPC" }
}
```

Here `name` matches the tool definition, and `input` follows the tool's `input_schema`.